Auditing an agent's individual actions across dozens of user accounts is the management burden that Anthropic contrasts with its own approach, which it describes as far less effort. When Claude's access is built around distinct Claude identities, an admin can cut it off with a revocation, and access stops in every place where that identity had been used. Claude Tag, which puts Claude in shared team channels, works this way under its agent identity model.